Either a rundown of passed and failed criteria or a confirmation that the rubric is satisfied comes out of an evaluation of an agent's artifact. For a financial model, the first kind might report that the revenue criteria passed while the criterion asking for clearly labeled sheets failed. Both kinds are the grader's explanation, the output of the evaluator in a Claude Managed Agents outcome (beta), where a session works toward a defined end result and is scored against a rubric.